**Which npm registry an MCP server package must be on**

A Model Context Protocol (MCP) server distributed through npm has to live on the public registry, `https://registry.npmjs.org`, for the MCP Registry to support it. Other npm registries are not currently supported. The MCP Registry is in preview, and breaking changes may come before general availability. In the server's `server.json` file, the package entry declares this type with the value `npm`:

```json
"registryType": "npm"
```